# Worked example: how a cart widget gets its election key

A shopping-cart MCP App, written in TypeScript with `@modelcontextprotocol/ext-apps`, runs on claude.ai on the web. Claude has called its tool twice, so two iframes exist. Each must broadcast an election key on a `BroadcastChannel` so the older one can disable itself. The key is the server's `createdAt` and `seq`, carried in the `toolresult` event.

**First mount, default listener.** The widget stays silent until `toolresult` arrives. A slow event keeps it out of the election for that time.

**First mount, with a fallback.** The developer swaps in a listener that settles a promise named `serverKeyReady`, by calling `resolveServerKey({ orderKey: sc.createdAt!, seq: sc.seq })` when `createdAt` in the event's `structuredContent` (`sc`) is finite. After `connect()`, the promise races a 1000 ms timer:

```ts
const serverKey = await Promise.race([
  serverKeyReady,
  new Promise<null>((r) => setTimeout(() => r(null), 1000)),
]);
orderKey = serverKey?.orderKey ?? Date.now();
seq = serverKey?.seq;
keyFinalized = true;
announce();
```

If the event wins, the server values are used. If the timer wins, `orderKey` becomes the client's `Date.now()` and `seq` is undefined; such a client value must not be compared with server values. The block sits after the `announce()` definition, because the channel has to exist before anything is posted on it.

**A later mount.** On the web, `hostContext.toolInfo.id` can be unchanged when the widget loads again. Having saved the resolved server key in `localStorage` under that ID, the cart reuses it until `toolresult` arrives, and switches to the event's key if it has one. The saved copy is only an optimization and guarantees nothing about correctness.